Midway through a session, a mobile-app build agent rewrites an old test result to be shorter and adds a new entry to its tool list. Its developer wants to know whether such changes are safe while long builds are in flight.

The agent combines async tools on the Claude API (slow calls answered at once with `status: "running"`) with preserved thinking, which applies a prefix check to requests. Normal async traffic is fine, since running results and late results both pass. Edits such as these can fail the check:

- adding the wait tool entry, or editing it
- editing a result that comes before a response with a thinking block
- after a compaction summary, dropping or editing a call still running at that point, or that call's latest result before it

Shortening the old test result may fall under the second item. What follows a failed check depends on the model.